# Briefing: Type Errors and Verifier Warnings in `agent-sdk-dev` 1.0.1

**The plugin.** `agent-sdk-dev`, the Agent SDK Development Plugin, is part of Anthropic's `anthropics/claude-plugins-official` repository. Its README gives the version as 1.0.1 and credits Ashwin Bhat of Anthropic as author. The plugin supplies the `/new-sdk-app` command, which creates Claude Agent SDK projects, and two verifier agents, `agent-sdk-verifier-ts` and `agent-sdk-verifier-py`, which check applications for correct setup and best practices.

**What happens at creation.** A command like the one below starts a new project, and for a TypeScript project it performs type checking without being asked:

```bash
/new-sdk-app code-reviewer-agent
```

**When type errors remain.** A TypeScript project may still show type errors after it has been created. In that situation the README points to two things to check: whether the project uses the latest version of the Claude Agent SDK, and whether its `tsconfig.json` meets the SDK's requirements.

**When a verifier reports warnings.** Each verifier report separates critical issues, which prevent functionality, from warnings about suboptimal patterns. For warnings, the README directs developers to go through the specific items in the report and to look up the SDK documentation references supplied with it. In the README's words, "Warnings don't prevent functionality but indicate areas for improvement."

**Re-running verification.** After changes to an application, a developer can trigger a verifier again with a plain request:

```
"Verify my SDK application"
```